Treat `mcp.max_result_bytes` as rollback protection when you upgrade self-hosted Claude Managed Agents from 0.16.0 or earlier and your agents use MCP servers. A value of `102400` preserves the earlier 100 KiB limit on a stored result. That matters because a larger result can end its session permanently after a rollback. Take the setting out only when two things are true: you're sure that you'll keep 0.20.0, and your servers have enough memory for results of up to 8 MiB.